**What's the strictest way to keep client tool output from feeding URLs to web fetch? I'd rather not audit every tool.**

Turn the whole source off in `url_sources`, the web fetch parameter on the Claude API that controls where fetchable URLs may come from:

```json
{
  "type": "web_fetch_20260309",
  "name": "web_fetch",
  "url_sources": {
    "client_tool_results": { "type": "none" }
  }
}
```

That excludes every client-side tool result. An `"except"` filter naming a single code-running tool is narrower: it leaves your remaining client tools as sources, and they can return text Claude wrote too, for example in an error message that quotes the input. With `"none"`, the other two keys keep their defaults, so URLs in user messages and in earlier web search or web fetch results stay fetchable.